# Configuration review: a Claude Desktop Bedrock rollout for Macs and Windows PCs

An administrator submitted these keys for a third-party (3P) deployment of Claude Desktop, meaning one whose managed configuration chooses the inference provider. The provider is Bedrock, and `inferenceIdpOidc` is configured but not reproduced here.

```
inferenceCredentialKind: "external-idp"
allowedPluginMcpServers: []
```

**Comment 1: two required keys are missing.** The `"external-idp"` kind arrived in v2.7032.0 (2026-09-22). On Bedrock it sends the signed-in user's token to a proxy for validation, so the draft needs `inferenceBedrockBaseUrl`. It also needs `inferenceModels`, because this combination does not discover models and they must be listed by hand.

**Comment 2: check that the empty list is intended.** `allowedPluginMcpServers` was added in v2.2553.0 (2026-09-17). Once it is set, Cowork, Chat and Code sessions connect a plugin's MCP server only if its URL matches an entry, and `[]` matches nothing. Servers in `managedMcpServers` and servers from organization plugins still connect. The restriction holds even if `managedMcpServers` is empty. Setting the key also stops the app from starting plugin MCP servers on the device, with organization plugins as the exception.

**Comment 3: the fallback plan does not need two configurations.** The author wrote that, if the team chose a credential helper instead, Windows would need a separate configuration because the executable lives at another path. v2.2553.0 removed that need with `inferenceCredentialHelperWindows`, which holds the absolute path of the helper executable for Windows devices. Windows reads it instead of `inferenceCredentialHelper`, so both keys can sit in one configuration for Windows and macOS or Linux.